**Q: I assumed my renewal date would stay tied to my old monthly billing day after I go annual on Claude Pro. Is that right?**

No. Once a Claude Pro plan moves from monthly to annual billing, the next billing date is set to one year from the date you switch. Your earlier monthly billing day doesn't determine it. For example, switching on March 10 puts your next billing date on March 10 of the following year.

The billing period itself becomes annual immediately when you confirm the change, and any unused time from your monthly subscription is credited automatically to the first annual invoice.